**Checking what your own script wrote**

Each morning, Kwame's script loads updated course schedules into the notes that a tutoring agent consults. The agent also edits those notes, so the history mixes both kinds of change. He has been keeping a local log of his own writes and comparing it against the list.

The beta List Memory Versions endpoint for Managed Agents memory stores on Amazon Bedrock can do this filtering. Its boolean query parameter `created_by_me`, when true, returns only versions that the caller wrote through the API. A version is the record of one change to a memory. The parameter defaults to false, which is why Kwame's unfiltered requests weren't limited to his writes. He makes the request as the same caller that performed the writes:

```
GET /anthropic/v1/memory_stores/{memory_store_id}/memory_versions?created_by_me=true
```